The billing cutoff for Claude Fable 5.2 launch resets is November 9, 2026 at 10:00 am PT. Fable limit resets, which restore usage spent on Fable models, go only to accounts on eligible plans with paid billing in place before that time. For Team and Enterprise seats, the organization's billing must have been in place and the seat holder must have joined the organization before then. A subscription that began before the cutoff but is still in a free trial receives its resets once it converts to paid. Self-serve Team trials count as paid.